`spiffe://prod.example.com/k8s-nodegroup/ns/my-namespace/sa/my-service-account/*` shows the right shape for `subject_prefix` when an Idira Secure Workload Access SPIFFE ID finishes with a pod or container name. On a Workload Identity Federation rule for the Claude API, the `*` replaces that final name, and every workload whose SPIFFE ID starts with the prefix gets access. The `/` in front of the wildcard must stay. Without it, the rule would admit `my-service-account-2` as well.